The dashboard at Mei's translation agency shows a spinner while a long document job runs, and staff cannot tell whether it is finished or waiting on them. Mei needs her Model Context Protocol (MCP) client to ask the server where the job stands.

The persistent workflow example in MCP proposal SEP-2322 (created 2026-02-03) has the client periodically check a task with `tasks/get`:

```json
{
  "jsonrpc": "2.0",
  "id": 2,
  "method": "tasks/get",
  "params": {
    "taskId": "echo_dc792e24-01b5-4c0a-abcb-0559848ca3c5"
  }
}
```

The result carries the task's `status`, for example `input_required` when the server needs more information or `completed` when it is done. It also includes `taskId`, `statusMessage`, the timestamps `createdAt` and `lastUpdatedAt`, `ttl` and `pollInterval`. Mei can drive the dashboard from `status`.

Since SEP-2322 is a Final proposal preserved as a historical record, she verifies details against the current MCP specification.